A paralegal who maintains the company's list of AI decisions has just triaged a request nobody had raised before, and she needs to know what to write down and where. The use-case-triage skill of Anthropic's ai-governance-legal plugin (claude-for-legal repository) has Claude propose the entry as one table row with four columns:

```
| [Use case description] | [Approved/Conditional/Never] | [Conditions if any] | [Reason if Never] |
```

The first column describes the use case, the second holds Approved, Conditional or Never, the third lists any conditions, and the fourth gives the reason when the answer is Never. The row goes under "Use case registry" in this file:

```
~/.claude/plugins/config/claude-for-legal/ai-governance-legal/CLAUDE.md
```